`schedule.cron.last_run_at` is a read-only String on the `anthropic_beta_deployment` resource of the Anthropic Terraform provider. It records the time at which the deployment's most recent scheduled run actually started. The value is null until a scheduled run completes, and it is preserved after the deployment is archived. Manual runs do not update it.